**The Server info comparison for Server Cards**

**Server info** is one of the comparisons that the MCP Inspector web client (2.21.0 and later) makes between a Server Card, the static JSON document describing a remote MCP server, and a live Streamable HTTP or SSE connection. It checks six card fields against the server's `serverInfo`: `name`, `version`, `title`, `websiteUrl`, `description` and `icons`. A modern server is allowed to omit `serverInfo`. In that case the Inspector does not grade the six fields and instead lists them as "Not compared, not reported by the server".